**What's the way to send a thumbs-up or other emoji reaction between participants in a Zoom Video SDK web session?**

Use the command channel, which carries custom messages such as reactions. In the Zoom plugin's Video SDK for Web reference (anthropics/knowledge-work-plugins), the sender gets `client.getCommandClient()` and sends the reaction as a JSON string. Receivers listen for `command-channel-message`, whose payload includes `text` and `senderName`. The parse is wrapped in try/catch because non-JSON messages may arrive too.

```javascript
const commandClient = client.getCommandClient();

const reaction = { type: 'reaction', emoji: '👍' };
await commandClient.send(JSON.stringify(reaction));

client.on('command-channel-message', (payload) => {
  try {
    const data = JSON.parse(payload.text);
    if (data.type === 'reaction') {
      console.log(`${payload.senderName} reacted with ${data.emoji}`);
    }
  } catch (e) {
    console.log('Non-JSON message:', payload.text);
  }
});
```

The check on `data.type` picks reactions out from other JSON messages.